The `data-consolidate` skill in the Claude for Manufacturing plugin can read a plant's ERP data from Infor M3, and it specifies how to interpret one particular response from that system. When an Infor M3 list call returns "Record does not exist", the skill classes this as an empty result. It tells Claude to report the result as empty and not to describe it as a failed pull of data.